A school's timetabling assistant on `claude-mythos-5-2` finishes collecting teachers' constraints and must begin booking rooms, which calls for a new prompt and a new set of tools. The chat has been summarized once, and its recent turns still carry reasoning.

Those recent turns are kept turns under compaction on the Claude API (beta, `compact-2026-09-04`). Since `claude-mythos-5-2` has preserved thinking and checks earlier thinking against its conversation, editing `system` or `tools` now can invalidate that thinking. Two routes avoid it.

To replace the parameters themselves, first compact the whole conversation so that no turns are kept, still using the old `system` and `tools`. Make the change on the following request.

To add an instruction or alter which tools are available, leave both parameters alone and append the change to `messages`.